# The Avanquest PDF API Extension

The Avanquest PDF API Extension is a plugin in the Claude marketplace, with its listing at claude.com/marketplace/plugins/avanquest-pdf-api-extension. It is an MCP (Model Context Protocol) server, meaning a program that offers a set of named tools for Claude to call. This particular server gives Claude Desktop access to PDF tools, and it reaches those tools through the Avanquest PDF API.

The marketplace listing summarizes the plugin in one sentence: "MCP server for the Avanquest PDF API, offering scalable tools for PDF conversion, merging, compression, splitting, and advanced document processing automation." The word "scalable" is the listing's own description of the tools.

A longer description on the same listing spells out the features. The extension converts PDFs to multiple formats and converts files back into PDF. It merges and splits files, compresses them and edits their pages. It adds password protection and watermarks. It also performs what the listing calls "advanced analysis of tags, forms, signatures, and attachments."

Four of the extension's 22 listed tools deal with analysis and extraction. They are `pdf_analyze_tag`, `pdf_insight`, `pdf_document_extract` and `pdf_ocr`, whose name uses the abbreviation for optical character recognition. The remaining tools cover conversion in both directions, file and page handling, and the protection, watermarking and signing of documents.